On macOS, a tool like Playwright or the iOS Simulator running in Claude Code's Bash sandbox may need to reach its XPC services, and `sandbox.network.allowMachLookup` is the setting that lets it. A sandboxed command that has to listen on a network port or connect to localhost on macOS needs a different key, `sandbox.network.allowLocalBinding`. You can write either one into user, project, local or managed settings.